Adaptive thinking in the Claude API lets Claude determine, for each request, whether to think before it answers. Claude therefore does not think on every request. Because the decision is made one request at a time, a single conversation can contain some turns with thinking and other turns without it. The thinking type for this behavior is named `adaptive`.